**Do I have to keep my hands off a Google Sheet while Claude is changing it? I don't want us tripping over each other.**

You can keep working. With Claude's live editing for Google Docs, Sheets, and Slides, you and Claude can edit the same file at the same time. Before each change it makes, Claude re-reads the file's current content. Even so, check the result yourself when the file is busy with edits. The pane that shows the file beside the chat works on Claude on the web in Chrome and on Claude Desktop with the built-in browser turned on.